A senior developer maintains a system that has been growing for well over a decade. He is sure it is too old and tangled for an AI model to help with, and he has no idea where he would even begin.

Yoni Assia, founder and CEO of etoro, addressed engineers who think their codebase is too old or too regulated in Anthropic's etoro case study. His advice was to start small: "Start with one real bottleneck. Give Claude the relevant context, ask it to map the system, propose changes and write tests, then let engineers review, approve and own the result." Following it, the developer would choose one slow point, supply Claude with the context around it, and request a map, proposed changes and tests. Review, approval and ownership stay with the engineers.